A per-message effort level does not survive Claude API on-demand compaction (beta `compact-2026-09-04`) when it was set inside the summarized messages. The `compaction` block that replaces those messages does not carry the level forward. Until a later message sets a level again, turns use the request's top-level `output_config.effort`. If the request sets no top-level value, the model's default effort applies.